**Design note: a subagent tree view built on Claude Code events**

*Goal.* Show which Claude Code subagent did what, and which agent launched it, using the OpenTelemetry export.

*Data to use.* The view must read events. Six attributes are never attached to metrics, since doing so would cause unbounded cardinality: `prompt.id`, `workspace.host_paths`, `workflow.run_id`, `workflow.name`, `agent_id` and `parent_agent_id`.

*Version floor.* Both agent attributes need Claude Code v2.1.310 or later.

*Nodes.* Each distinct `agent_id` is one node. The attribute names the subagent that raised the event, and events carrying it include that subagent's API and tool events, its `assistant_response` events, and the `subagent_completed` event when it finishes. An event with no `agent_id` may come from the main session or from an in-process teammate, as neither carries the attribute, so the view shouldn't label every such event as main-session work.

*Edges.* `parent_agent_id` supplies the link. It holds the `agent_id` of the agent that spawned the subagent or last resumed it. Claude Code omits it when that agent is the main session, so a subagent event with no parent attaches to the root. Because of the "last resumed" rule, the parent on an event isn't necessarily the original spawner.

*Joining to spans.* The subagent's span also has an `agent_id`. It is either identical to the event value or has a label inserted after the leading `a`. An event value of `a3f2c1b4d5e6f7a80` can correspond to `acompact-3f2c1b4d5e6f7a80` on the span, so the join has to accept both forms.

*Context fields.* `prompt.id` groups activity under a user prompt. It is a UUID shared with subsequent events until Claude Code clears or replaces it. `workspace.host_paths` is a string array of the host workspace directories selected in the desktop app.